Reading a required one-value `Type` now means a plain string comparison, both in Go SDK v2 responses and in C# SDK v13 of the Claude API (API version `2026-10-21`). In C#, the beta enum member `BetaManagedAgentsAgentMessageEventType.AgentMessage` is gone. Code whose aim is to distinguish union variants should stay on the unchanged `TryPick*`, `Switch`, and `Match` methods. For a direct check of the property, the C# method is `GetString()`:

```csharp
if (message.Type.GetString() == "agent.message") { }
```